**Rendering Zoom video on Windows without converting YUV**

A standard application that wants video on screen without writing YUV conversion code can let the Zoom Video SDK for Windows render straight into its window handle (HWND). According to the video-sdk/windows skill in the Zoom plugin for Claude, this route brings hardware acceleration, freedom from artifacts, short code, better performance, SDK-managed window resizing and aspect ratio handling. Of the SDK's two rendering approaches, this is the one the skill recommends for most use cases, and it is called the Canvas API.